The chat window of a catering planner stays blank at a predictable moment. Two supplier quotes run in the background, the first one returns, and the user sees nothing about it until much later. The interface renders only `text` blocks.

With async tool calls on the Claude API, Claude can report on one call and then use the `wait` tool for another that is still running. That order makes the report text written before a tool call. On some Claude models, such text can come back as a `thinking` block instead of a `text` block, and `wait` counts as a tool call here. At the default `thinking.display` on those models, the `thinking` block is empty, so there is nothing to render.

An application that has to show these reports should give Claude a tool that sends the user a message, declared in `tools` on the first request.